**Q: Still on MCP `2025-11-25`, client declares `tasks.*`. Which task methods apply?**

You get the legacy experimental tasks of the Model Context Protocol `2025-11-25` specification. As SEP-2663 (created 2026-04-27) summarizes it, the client opts into task augmentation one request at a time by sending the `task` parameter on `CallToolRequest`. The server then uses `tasks/result`, `tasks/get`, `tasks/cancel` and, where it is supported, `tasks/list`, all as that specification defines them.

The newer Tasks extension, identified as `io.modelcontextprotocol/tasks`, does not apply to this combination of version and capability. The two designs are not wire-compatible, so the extension's rules, such as the server deciding per request whether to create a task, don't carry over.